**DoubleVerify plugin for Claude: how does it pick the program when a tool wants a `program_id`?**

That job belongs to the dv-program-context skill. In the DoubleVerify (DV) plugin, a Beta listing in the Claude marketplace, this skill is used whenever a DV data tool requires a `program_id` argument. It establishes which PIAM program applies to the current chat in two steps: it calls `list-my-programs`, and then it confirms the choice with the user. The selection is therefore checked with you, and the skill's description scopes it to the current chat.